**`Map<sessionId, Transport>` and `sessionIdGenerator` in the SEP-2567 survey**

`Map<sessionId, Transport>` routing is TypeScript SDK boilerplate that appeared in 3.5% of repos in the 1000-repo survey of open source Model Context Protocol (MCP) servers cited by SEP-2567 (created 2026-03-11). A sessionless SDK transport removes it. Another 2.8% touched sessions only in transport setup, passing `sessionIdGenerator` and never reading the ID. Their migration is to delete one constructor option. Neither category was counted as using the session ID for application semantics.